# Incident review: a pipeline that applied the whole repository

**What happened.** A team kept its Claude Managed Agents definitions in a monorepo and synced them with `ant apply`, the command in Anthropic's `ant` CLI (2.18.0 or later) that creates or updates resources from files. Their CI job ran `ant apply --yes .` from the repo root. The data science group then added a conda `environment.yml`, and the platform group added Kubernetes manifests under `deployments/`. The next plan included both.

**Why.** Given `.` or any directory, `ant apply` descends to any depth and applies whatever looks like a resource. The conda file matched because its name starts with `environment`, one of four filename kinds (`agent`, `environment`, `memory_store`, `deployment`) that count when they lead the name. The manifests matched because they sat directly in `deployments/`, and the same holds for `agents/`, `environments/`, `memory_stores/` and `vaults/`. A top-level `type:` key or a directory holding a `SKILL.md` also qualifies. Claude Code plugins use these names too, and a cloned repository can hold files nobody has read.

**Corrective actions.**

1. CI names the project's resource directories, never `.`.
2. Pull requests get a plan only. The apply runs only on push to the default branch, where the merge is the approval.
3. Both jobs run from the directory that holds `claude-lock.json`, here the repo root.
4. The apply job commits `claude-lock.json` afterwards.

```sh
# pull request
ant apply --dry-run agents environments

# push to the default branch
ant apply --yes agents environments
```

The fourth action matters because `claude-lock.json` records each resource's ID. The first run writes it wherever the command is run, and later runs read it to update the same resources. Without it, they create duplicates.